**The term that covers affiliates, licensors, distributors, and service providers**

Anthropic's affiliates, licensors, distributors, and service providers were brought under one shared label in the company's Consumer Terms of Service. This happened through a change to a definition, made in the update effective April 15, 2024. A reader of those updated terms who wanted to know which word included a licensor or a distributor of Anthropic would find it in the defined term "Providers."